**From `low` to `max`: expressing a level for an agent**

Between `low` and `max`, Claude Managed Agents names three more levels, `medium`, `high` and `xhigh`, for five in total. Not every model necessarily supports all five, and an unsupported level in a per-session `model` override returns a 400 error. A level may be written as the string `"high"` or as the object `{"type": "high"}`. Either spelling is the value of `effort` in the agent's `model` object:

```json
{"id": "claude-opus-5-6", "effort": "high"}
```